**When a large tool library crowds the context and hurts tool choice**

Fifty tool definitions can consume 10-20K tokens before an agent has done anything useful, and those tokens are no longer available for the task. Loading many tools has a second cost: once more than 30-50 are in context together, accuracy in selecting the right one drops. The Claude Agent SDK handles both the context cost and the accuracy loss with tool search, which has the agent look up and load only the tools a task needs.